Quiz retakes in Claude Academy, Anthropic's learning site, are unlimited. Every attempt is graded fresh, and a failed attempt from earlier never counts against the learner. One exception affects timing: Academy has a daily limit on completion badges, the credentials earned by passing a course's quizzes. After a learner reaches that limit, quizzes in courses where they don't yet hold the badge stay closed until midnight US Pacific time.